While scoring a general-knowledge research assistant for a public library, an analyst finds that a few runs were halted before producing an answer, and is unsure whether to drop them or count them as failures.

Anthropic faced this in its September 24, 2026, elapsed-time runs of Claude Opus 5.5 on the Claude API, which kept the production safety classifiers on. A classifier stopped three attempts in each configuration on DRACO, the deep-research benchmark, all on a single task. On Humanity's Last Exam, it stopped 3% to 4% of each configuration's attempts. Every stopped attempt scored 0 and stayed in the reported numbers.

Anthropic also checked the alternative: leaving out that DRACO task, or those exam attempts, changes no finding. The analyst can do the same, scoring halted runs as 0 and then recomputing without them to confirm the comparison between configurations holds.